**Time limit on scanned skills**

The time limit is one of the limits on scanned skills in Skills over MCP. When Anthropic scans a skill, it fetches the skill's listed files from the MCP server, and the server must return all of them in less than 55 seconds in total. The figure covers the whole set of files together. Scanning applies to skills from directory connectors, and from custom connectors in Enterprise organizations that have security scanning turned on.